**The "time matters" sentence and elapsed-time clock on physics problems**

The "time matters" sentence tells an agent to avoid unnecessary time, and the clock adds a marker such as `[elapsed 252s]` before every request. Anthropic tested both together with Claude Opus 5.5 at `medium` effort on an internal set of 70 research-level physics problems. A single agent took 7% less time at 4% lower cost on the typical problem and scored 3.0 points lower (95% interval 0.4 to 5.6 lower). For a team, meaning a lead agent able to start helpers, typical time moved 3% or less with no clear score change.